**I've been treating Claude's thinking blocks as ordinary conversation data that any account can send back. Is that true for Claude Haiku 5.5?**

No. A thinking block is a content block of type `thinking` in a response, and those that Claude Haiku 5.5 produces are tied to their origin. They work only in the account that produced them, or in an account linked to that account. An unrelated account can't make use of them.

You may be holding such blocks without having asked for them. Adaptive thinking is on by default in Haiku 5.5, so a response can start with one or more `thinking` blocks even when the request never mentions thinking. If you save full responses and later replay them, send each conversation through the account that generated it.